On his first try at extending Claude Code, a student named Femi writes his code, runs a check that reports no problems, and then sees nothing happen in a session.

He is building a mod, whose code lives in a hooks module such as `register.js`. The check he ran was:

```bash
claude plugin validate ./first-mod
```

The clue is something missing from the output: validation passes but lists no `hooks` line. That combination means `hooks/hooks.json` has no `modules` key, or the key is misspelled. Femi opens the file, finds that he typed the key without its final letter, and corrects it so that `hooks/hooks.json` contains:

```json
"modules": ["./register.js"]
```

If the key had been absent altogether, adding that same entry would be the fix.